The Model Context Protocol (MCP) moves two jobs off the developer's own server: defining tools and executing them. A tool here is a function that Claude can call, paired with a schema that describes it. Under MCP, dedicated and specialized MCP Servers take on both jobs, which means the developer no longer needs to build every tool function that Claude will use.